Four categories belong in a headcount reconciliation prompt for Claude Cowork: hired-not-planned (unplanned hires), open reqs (budgeted heads still open), ghost roster (roster entries with no payroll), and miscoded contractors (contractors coded as FTE, or full-time equivalent). These are the answers business partners need, and listing them means Claude returns the reconciliation already tagged.